A team building an admin panel for a code-migration service keeps its own table of helper agents, pieced together from log lines, and the table drifts out of date. They want to see every helper, inspect one and retire finished ones. In Claude Managed Agents (beta), each agent in a multiagent session runs in a thread, a context-isolated event stream, and three endpoints cover these needs.

`GET /v1/sessions/{sid}/threads` lists the threads, `GET /v1/sessions/{sid}/threads/{tid}` retrieves one, and `POST /v1/sessions/{sid}/threads/{tid}/archive` archives one. In the Python SDK:

```python
threads = client.beta.sessions.threads.list(session_id)
thread = client.beta.sessions.threads.retrieve(thread_id, session_id=session_id)
client.beta.sessions.threads.archive(thread_id, session_id=session_id)
```

The list call takes the session ID as its argument. Retrieve and archive take the thread ID first and the session ID as a keyword. The SDK sets the `managed-agents-2026-04-01` beta header automatically on these calls.